**Q: We run a seasonal business, and my understanding is that the Data Analyst plugin's statistical-analysis skill favors comparing with last year for companies like ours. Have I got that right?**

Yes. Anthropic's statistical-analysis skill calls year-over-year (YoY) comparison the "Gold standard for seasonal businesses." It is one of four period-over-period comparisons that the skill lists under trend analysis.

The other three are week-over-week (WoW), which compares a day to the same day last week; month-over-month (MoM), which the skill words as "Compare to same month prior"; and same-day-last-year, which compares a specific calendar day. The skill is part of the Data Analyst plugin in Anthropic's knowledge-work-plugins GitHub repository.